**My session's badge in the self-hosted Claude Managed Agents console says Idle. That means the agent has finished, right?**

Not necessarily. In the console on a self-hosted Claude Managed Agents server, the session's badge says **Idle** while a tool call is waiting for you.

Look at the tool call cards on the session's page. When a tool call waits for your decision, its card shows two options, **Approve** and **Deny**. If you see those on a card, the **Idle** badge reflects a call that is waiting on you, and you respond by choosing one of them.